An IT generalist at a sailing school is adding Claude to its course-enquiry form. He drafts a plan: subscribe separately in AWS Marketplace, then hunt there for the private offer Anthropic extended to the school's parent company account.

Sign-up for Claude Platform on AWS, the Claude API platform billed through AWS Marketplace, handles both. On its service page in the AWS Console, he clicks **Sign up**, reviews Anthropic's End User License Agreement, the AWS Privacy Notice and the AWS Customer Agreement, selects the agreement checkbox and clicks **Continue**.

AWS then arranges the Marketplace subscription for him. A **Sign-up in progress** banner appears, and he should stay on that page for the few minutes it takes until the automatic redirect. If the organization has a private offer from Anthropic, the Console looks it up and prompts him to accept it in AWS Marketplace.